**Terse version: long tool chain, want a status line, reasoning must stay hidden. Options?**

Progress updates. While Claude works through tool calls, it writes brief notes between them covering two things: what it found, and what it will do next. Your app can surface those notes as a status line, and the reasoning stays out of view.

This suits long agent tasks on Claude Platform where users otherwise can't tell what's happening, such as a research assistant that runs many lookups before replying. You don't need to turn on thinking summaries (`"display": "summarized"` in the Messages API `thinking` object) to keep people informed, because progress updates are separate notes and work while the thinking text remains hidden.